`subagents.predefined_agents` accepts `{"type": "self"}` beside ordinary agent IDs, which lets a Claude Managed Agents (beta) lead spawn a copy of itself alongside its specialists. That entry is listed under the lead's own name, and the lead's `description` can explain what a copy is for. These are Python SDK arguments for `client.beta.agents.create`, with `reviewer` and `test_writer` created beforehand:

```python
description="Plans and makes code changes and integrates specialist reports. A copy can be spawned to own one independent change.",
multiagent={"type": "multiagent_20261001",
            "subagents": {"type": "enabled", "predefined_agents": [reviewer.id, test_writer.id, {"type": "self"}],
                          "inline_agents": {"type": "disabled"}},
            "workflows": {"type": "enabled", "predefined_agents": [reviewer.id],
                          "inline_agents": {"type": "disabled"}}},
```